**Claude Code says "No browsers are connected", but Chrome is right there on my screen. Why can't it see it?**

An open window meets only part of the requirement. Chrome must be open with the Claude in Chrome extension signed in to the same claude.ai account and organization as Claude Code. The same error appears when Claude Code can't reach `bridge.claudeusercontent.com`.

Work through the two causes in that order. Confirm that Chrome is open and that the extension's sign-in matches, using the `Organization` row of `/status` to see Claude Code's organization. If everything matches, check that your network allows Claude Code to reach `bridge.claudeusercontent.com`.